Upgrading from research preview is the procedure that fixes two tunnel client errors on older MCP tunnels in Claude Enterprise. One is `is below minimum supported version` on a research preview tunnel running a release before 3.0.0. The other is `invalid credential` on a research preview tunnel for chart 2 or earlier, marked "This is a beta tunnel". In every other case of `is below minimum supported version`, upgrade to the latest release.